How much thinking must go once a secret, personal data or injected text has been removed from a Claude conversation? Everything after the text's first appearance, or all of it when the text was in `system` or `tools`. Both `thinking` and `redacted_thinking` blocks count, because any of them may echo the text and their contents can be neither read nor edited. Deletion has to happen in the stored history itself, which is left intact by the `prefix_mismatch_behavior` value `"drop_block"`.